Friday is payday at a small landscaping company, and on Tuesday the owner is unsure whether there is enough money for her crew. Several clients have not paid, and supplier charges are coming due.

With the Intuit QuickBooks plugin for Claude, she can check whether she can cover payroll. The same plugin lets her see which customers owe her money and manage her bills, so both sides of her worry are covered. For a wider view, she can pull her profit and loss or her cash flow. The Claude changelog listed these abilities on December 7, 2026, in addition to the plugin's bookkeeping tasks of categorizing, matching and reconciling transactions. She gets them by adding the plugin from Plugins and connecting her Intuit account; the plugin is available in the US.